**Worked example: pricing a nightly Claude Fable 5.1 job**

A team runs a nightly job on Claude Fable 5.1 through the Claude API. Each run consumes 2 million input tokens and produces 400,000 output tokens. Claude Fable 5.1 costs $10 per million tokens (MTok) of input and $50 per MTok of output.

- Input: 2 × $10 = $20
- Output: 0.4 × $50 = $20
- Total at base rates: $40 per run

Submitting the same work through the Batch API takes 50% off both input and output, which brings the run to $20. Prompt caching has separate rates. A cache read on Claude Fable 5.1 costs $0.25 per MTok, but that figure does not carry over to every model, because the cache read price differs by model. To compare candidates, the team opens the Claude Platform Pricing page at https://platform.claude.com/docs/en/about-claude/pricing, which holds the complete price list together with batch discounts and prompt caching rates.

The estimate also needs a time horizon. Claude Fable 5.1 is a legacy model that is still active, and its retirement will come no sooner than September 1, 2027. Lifecycle status and retirement commitments of this kind are listed for every Claude model on the "Model deprecations" page, https://platform.claude.com/docs/en/about-claude/model-deprecations, so the team can check any alternative there too. One alternative is the current Fable model, Claude Fable 5.2, at $8 input and $40 output per MTok, where the same token counts would cost $16 + $16 = $32 at base rates.

Finally, the estimate records the Claude API model ID, `claude-fable-5-1`. A reader who wants to understand how such IDs, aliases and pinned snapshots work is pointed to "Model IDs and versioning" at https://platform.claude.com/docs/en/about-claude/models/model-ids-and-versions.